How much a design choice depends on the weighting of its criteria is tested on every trade study that the Claude for Manufacturing plugin writes, requested or not. The test identifies the point at which a different option would win, the criterion carrying the decision, and any option that loses under all plausible weightings. The resulting memo records the rejected options with reasons and does not hide the open risks in its own recommendation. The skill behind this sensitivity analysis and memo is `trade-study-report`.